Back from two weeks of leave, Aiko, counsel at an energy company, wants to know what her regulators published while she was away and whether any one item conflicts with company policy.

Two skills in the `regulatory-legal` plugin of Anthropic's claude-for-legal repository handle this. The first checks regulatory feeds on the spot and reports what's new:

```
/regulatory-legal:reg-feed-watcher
```

When an item needs a closer look, the second diffs that specific regulatory change against the policy library, with `[reg]` standing for the change she picks:

```
/regulatory-legal:policy-diff [reg]
```

What the diff compares against depends on her setup. It runs against the indexed policies. If the policy library isn't connected, it runs against whatever Aiko pastes in. Either way, the result is a draft for her to review and verify.